**Q: Once my Claude Code slash command passes testing, that's the end of the workflow, isn't it?**

Not in the workflow from Anthropic's command-development skill (part of the plugin-dev toolkit). Testing is step four of five, and a refine step follows it. Refining consists of four activities:

- Improving prompt clarity
- Handling edge cases
- Adding examples in comments
- Documenting requirements

The full sequence runs design, create the file, add frontmatter, test, refine. Two of the refine activities line up with the skill's best practices for slash commands, which recommend adding comments to explain complex logic and considering errors such as missing arguments or files.